**One formula for any Zoom Video SDK for Windows feature**

Implementing any feature of the Zoom Video SDK for Windows comes down to three steps, in the view of the Zoom plugin's `video-sdk/windows` skill. A developer obtains the singleton, writes the delegate implementation, and then subscribes and uses the feature. The skill claims that learning this sequence is enough to build any SDK feature. It summarizes the formula as Singleton → Delegate → Subscribe and documents it under the name SDK Architecture Pattern. The plugin is partner-built and published in the anthropics/knowledge-work-plugins GitHub repository.